The rule file `account-only-systems.md`, part of Anthropic's Claude for Financial Advisors plugin, tells Claude to find a household's accounts itself when it works with an account-only system. That term means a system such as a custodian, which records accounts and their owners but has no household object. The work happens before the system's read, the lookup of account data, goes out. Claude is to search the system's client and account-owner records by the household members' names and then ask the advisor which accounts belong to the household.